**Q: Three dynamic workflow runs were open when I interrupted my Claude Managed Agents session. One kept working and two went quiet. Is that a bug, and how do I wake the quiet ones?**

That mix is allowed. After a `user.interrupt` in Managed Agents (beta), each open run might pause or keep running, and its events might not show which, so silence on the stream doesn't tell you a run's state.

To resume, send a `user.message` asking the agent to continue its runs. The runs might be waiting for exactly that message. If the session is `idle` with `budget_reached`, raise or remove the budget first.

Don't leave them for long on the assumption that the clock has stopped. A paused run's lifetime might keep passing, and the run can end with `timeout_error` while paused.